`deployment_runs.list` under `client.beta` in the Python SDK iterates over the trigger attempts (deployment runs) of a Claude Managed Agents (beta) scheduled deployment:

```python
for run in client.beta.deployment_runs.list(
    deployment_id=deployment.id,
):
    print(run.created_at, run.session_id or run.error.type)
```

Each line shows a timestamp followed by the session ID or, for a failed run, the error type. Adding `has_error=True` to the call keeps only runs with errors, whose `run.error.type` and `run.error.message` can then be printed.